**We're weighing batch jobs and prompt caching to cut our Claude API bill. Do I need to hunt down those rates in different places?**

One page has both. The Claude Platform Pricing page, https://platform.claude.com/docs/en/about-claude/pricing, carries the full price list, and batch discounts and prompt caching rates are part of it.

Check the row for your specific model, because the price of a cache read differs by model. For Claude Fable 5.1, base input is $10 / MTok (per million tokens) and output is $50 / MTok. A 5m cache write costs $12.50 / MTok, a 1h cache write $20 / MTok, and a cache read $0.25 / MTok. The Batch API takes 50% off input and output.